**A teammate told me the Granola plugin is strictly read-only, so Claude can look at notes but never write or change anything. True?**

Your teammate is mistaken. The Granola plugin's tool list in the Claude Marketplace includes several tools for creating and editing notes: `create_meeting_note_from_transcript`, `generate_summary`, `list_templates`, `update_private_notes`, `update_meeting_title` and `update_summary`. Judging by the names, these create a meeting note from a transcript, generate or update a summary, list templates, and edit private notes or a meeting's title. They sit alongside reading tools such as `search_meetings` and `get_meetings`. The listing supplies only the tool names, with no further description of how each works.